**The Helm method for changing a Claude Enterprise MCP tunnel**

The Helm method has two parts: edit `values.yaml`, then upgrade the release using the chart version and digest that were recorded for the install.

```bash
helm upgrade mcp-tunnel \
  oci://us-docker.pkg.dev/anthropic-public-registry/charts/tunnel:<chart-version>@<chart-digest> \
  -n mcp-tunnel \
  -f values.yaml
```

The file passed with `-f` must be complete. Avoid `--reuse-values` for a Claude Enterprise MCP tunnel, since Helm can then keep a route that was deleted. An install with another name uses it in place of `mcp-tunnel`.